**`provider_config` for an AWS external key**

`provider_config` is a nested object in the response of the Claude API's beta Get External Key endpoint. In the example, which shows an AWS key, it has four fields: `type` set to `"aws"`, `kms_arn` with the ARN of an AWS KMS key, `region` such as `"us-east-1"`, and `role_arn` with an IAM role ARN. Provider fields become effectively immutable once any workspace references the config.

```json
"provider_config": {
  "kms_arn": "arn:aws:kms:us-east-1:111122223333:key/abcd1234-5678-90ab-cdef-000011112222",
  "type": "aws",
  "region": "us-east-1",
  "role_arn": "arn:aws:iam::111122223333:role/anthropic-cmek"
}
```